Sorted by version number, the Claude models that can be prompted directly fall into these groups:

- 5.6: `claude-opus-5-6`, `claude-sonnet-5-6`
- 5.5: `claude-opus-5-5`, `claude-sonnet-5-5`, `claude-haiku-5-5`
- 5.2: `claude-fable-5-2`, `claude-mythos-5-2`
- 5.1: `claude-fable-5-1`, `claude-mythos-5-1`
- 5: `claude-opus-5`, `claude-sonnet-5`, `claude-fable-5`, `claude-mythos-5`
- 4.x: `claude-opus-4-8`, `claude-opus-4-7`, `claude-opus-4-6`, `claude-sonnet-4-6`, `claude-opus-4-5-20251101`, `claude-haiku-4-5-20251001`
- Preview: `claude-mythos-preview`

All of these IDs are supported by the Messages API.